Since Monday, Elena's personal deployment skill in Claude Code has asked for permission before using tools that it used to run without asking. A colleague's skill behaves as before. The difference is that Elena's declares `hooks` in its frontmatter, and her organization has just set `"strictPluginOnlyCustomization": ["hooks"]` in managed settings.

Under that `"hooks"` lock, a personal or project skill that declares `hooks` loses the pre-approval granted by its `allowed-tools` field. Users then see permission prompts for the tools that field lists.

There are two cases in which the pre-approval stays. A skill that declares no `hooks` keeps it, which explains her colleague's experience. A skill that does declare `hooks` keeps it when it runs in a subagent through `context: fork`. Elena can remove the `hooks` declaration, whose hooks no longer run under the lock, or run the skill that way.